Facing an empty policy editor, the developer of a crossword-hint service needs to know who gets which rights on his company's new encryption key.

The sample AWS KMS key policy for customer-managed encryption keys (CMEK) on Claude Platform on AWS uses `"Version": "2012-10-17"` and three Allow statements:

| Sid | Principal | Actions |
| --- | --- | --- |
| `AccountRootAdmin` | `arn:aws:iam::<AWS_ACCOUNT_ID>:root` | `kms:*` |
| `AllowClaudePlatformOnAWSCrypto` | `aws-external-anthropic.amazonaws.com` | `kms:Encrypt`, `kms:Decrypt`, `kms:GenerateDataKey` |
| `AllowClaudePlatformOnAWSDescribe` | `aws-external-anthropic.amazonaws.com` | `kms:DescribeKey` |

He replaces `<AWS_ACCOUNT_ID>` with the ID of the AWS account that hosts his organization. The second and third statements must each carry an `aws:SourceArn` condition. The third, written out in full:

```json
{
  "Sid": "AllowClaudePlatformOnAWSDescribe",
  "Effect": "Allow",
  "Principal": {
    "Service": "aws-external-anthropic.amazonaws.com"
  },
  "Action": "kms:DescribeKey",
  "Resource": "*",
  "Condition": {
    "ArnLike": {
      "aws:SourceArn": "arn:aws:aws-external-anthropic:*:<AWS_ACCOUNT_ID>:workspace/*"
    }
  }
}
```